**Q: I need to work out how a rival positions its product, but I'm not sure where to look. Where does the competitive-brief skill suggest finding that language?**

Five sources are named in the competitive-brief skill of Anthropic's product-management plugin for extracting a competitor's positioning, meaning its target customer, category, key benefit and differentiator:

- The homepage headline and subheadline
- The product description on app stores or review sites
- Sales pitch decks, which are sometimes leaked or shared by prospects
- Analyst briefing materials
- Earnings call language, for public companies

Two of these come with conditions. Earnings call language applies to public companies, and pitch decks are only sometimes leaked or shared.